The only in-house lawyer at a mid-sized manufacturer is handling an acquisition, preparing paperwork for the next board meeting, and trying to remember which subsidiaries have filings due in which places. She wants to know whether one add-on for Claude covers that whole spread of work.

Corporate Legal, a plugin listed in the Claude marketplace at claude.com/marketplace/plugins/corporate-legal, describes itself as covering all three jobs. According to its listing, it runs mergers and acquisitions (M&A) diligence at scale with cited tabular review, meaning findings laid out in tables with citations. For the deal itself, it builds disclosure schedules and closing checklists. For the board, it drafts consents and minutes in house format, which is the company's own style. For the subsidiaries, it tracks entity compliance deadlines across jurisdictions. The listing page carries an "Add to Claude" link.